**Can my agent work somewhere separate so it doesn't mess with my main checkout? And could it reuse a git worktree I already have? I'm on the TypeScript Agent SDK.**

Yes to both, through the `EnterWorktree` tool. It creates a temporary git worktree for isolated work and enters it. Supplying `path` changes that: Claude switches into an existing worktree and no new one is created.

```typescript
type EnterWorktreeInput = {
  name?: string;
  path?: string;
};
```

Each field is optional, but `name` and `path` are mutually exclusive, so one call can't carry both. Limits apply to `path`. On first entry it must be a registered worktree of the current repository, or of a nested repository in a multi-repo workspace. From inside a worktree session, it must be under `.claude/worktrees/` of the session's repository.